**How do I remove someone from the default workspace's member list on Claude Platform? I can't find the list anywhere.**

You can't find it because it doesn't exist. The default workspace, which every Claude Platform organization has, keeps no member list of its own. Access to it follows each member's organization role, so the organization role is what decides a person's access there.

Getting rid of the workspace isn't an option either: the default workspace cannot be renamed, archived or deleted. If you want a space where you pick the members yourself, use an additional workspace. Members can be assigned to each additional workspace that an organization creates.